**Large batches in parallel, small requests handled directly (Python)**

The goal here is a contract reviewer on `claude-opus-5-6` that reads one or two contracts itself and sends larger batches to a background workflow run of many agents. It has no use for the web, so two tools of the agent toolset are disabled. With the Python SDK, these pieces go to `client.beta.agents.create` in the Claude Managed Agents beta:

```python
system = "You review contracts. When you're asked to review more than a few contracts, start a workflow run that reads them in parallel and combines the findings. Review one or two contracts yourself, without a run."
configs = [
    {"name": "web_search", "enabled": False},
    {"name": "web_fetch", "enabled": False},
]

agent = client.beta.agents.create(
    name="Contract Reviewer",
    model="claude-opus-5-6",
    system=system,
    tools=[{"type": "agent_toolset_20260401", "configs": configs}],
    multiagent={"type": "multiagent_20261001", "workflows": {"type": "enabled"}},
)
```

Amazon Bedrock doesn't accept this `multiagent` type.